`claude logs <id>` is one of three ways to read the output of a Claude Code background shell job, a command started with `claude --bg --exec` or agent view's `!` prefix. The other two are in agent view (research preview): attach to the job's row, or press `Space` to peek without attaching. Claude Code holds the captured output in memory and doesn't write it to disk. About five minutes after the command exits, the row and its output are cleaned up automatically, so read the result before then if you need it.